**Turning off URL fetching for a Claude Managed Agents agent. Syntax for the C# SDK? PHP too, if it's different.**

Both languages use the same per-tool type, `BetaManagedAgentsWebFetchToolConfigParams`, to configure the built-in `web_fetch` tool, but they construct it differently. C# uses an object initializer:

```csharp
new BetaManagedAgentsWebFetchToolConfigParams { Enabled = false }
```

PHP calls the static `with` method and passes a named argument:

```php
BetaManagedAgentsWebFetchToolConfigParams::with(enabled: false)
```

Either result is one entry for the `configs` array of `agent_toolset_20260401`, equivalent to the JSON `{"name": "web_fetch", "enabled": false}`. It affects only `web_fetch`; `web_search` needs its own entry, built from its own per-tool type, if you want that disabled as well.